Half of a pet-adoption matching service calls the Claude API directly, and the other half calls Claude through Amazon Bedrock. The engineering lead set a single calendar reminder for when their model retires, copied from the Claude API's deprecation schedule.

One date may not cover both halves. Amazon Bedrock is a partner-operated platform, and on such platforms the partner sets lifecycle dates. Those dates can differ from the Claude API schedule for the same model.

The lead needs two reminders. The Claude API half follows Anthropic's schedule, and Anthropic's model deprecations page defines the lifecycle terms Deprecated and Retired. The Bedrock half takes its date from Amazon Bedrock's model lifecycle page, which gives the current retirement date of any model on Bedrock.